A team lead, Esther, must report how many tokens and tool calls each benchmark question consumed. Her developer records only the last response, so questions that needed several API calls look too small, and nothing stops a run that never finishes.

The `sample()` function in the Claude Cookbook's agentic search harness, written for the Claude Messages API in Python, solves both. It loops for up to `max_turns` (100 by default in that code). It sums `input_tokens`, `output_tokens` and `cache_read_input_tokens` from each response's `usage`, and counts tool calls as content blocks of type `server_tool_use`.

```python
usage = {"input_tokens": 0, "output_tokens": 0, "cache_read_input_tokens": 0}
tool_calls = 0
# after each response in the loop:
usage["input_tokens"] += response.usage.input_tokens
usage["output_tokens"] += response.usage.output_tokens
usage["cache_read_input_tokens"] += (
    getattr(response.usage, "cache_read_input_tokens", 0) or 0
)
tool_calls += sum(
    1 for b in response.content if getattr(b, "type", "") == "server_tool_use"
)
```

A question still unfinished after `max_turns` raises a `RuntimeError`.